**Q: I figured deleting an old user profile only clears out the EFS side. The customer is staying on zero data retention, so can I delete now and recreate later?**

That order is backwards. On Claude Platform, deleting a user profile removes its eligibility mark, and the same mark covers zero data retention (ZDR) as well as Enterprise Frontier Safeguards (EFS). Move a customer who keeps ZDR to a new, approved user profile first, and delete the old one only after that.

Check whether you need to delete at all. A customer you still serve should keep their user profile unchanged, and any replacement has to stay within the limit on changes. To end EFS while keeping ZDR, you can keep both the profile and the mark and only move the traffic.